**Auto mode in Claude Code refuses `terraform destroy` no matter what I say, correct?**

Not quite, because the block is conditional. Claude Code 2.1.183 made auto mode block three infrastructure teardown commands unless you asked for the specific stack:

```bash
terraform destroy
pulumi destroy
cdk destroy
```

What matters is whether your request covered the particular stack being destroyed. When it didn't, the command is blocked. This change shipped in 2.1.183 as part of the same auto mode safety improvement that blocks destructive git commands such as `git reset --hard` when you didn't ask to discard local work.